Beatriz keeps a helper script in her repository, and Claude Code runs it automatically after edits. She pointed to it with a path relative to the project's top folder, and it stops being found when Claude is working from a different directory.

Her automation is a Claude Code hook, a command that runs at a specific point in Claude Code's lifecycle, and the remedy is the `CLAUDE_PROJECT_DIR` environment variable. Using it in a hook command references scripts stored in the project, so the command works regardless of Claude's current working directory.

Beatriz edits the hook's command in `.claude/settings.json` so that the script's path is built from `CLAUDE_PROJECT_DIR`. Hooks in that file are project-level and can be checked into the repo, so her teammates receive the corrected command along with the script.